A platform administrator is connecting an internal service to Claude Code for his team. Each time he tries to sign in to the service, it rejects the attempt, and repeating the steps gives the same result.

Claude Code shows one of these messages:

```
This service doesn't accept sign-ins from Claude Code
Incompatible auth server: does not support dynamic client registration
```

The second line states the obstacle: the service's authorization server lacks dynamic client registration, the mechanism by which an application registers itself on the spot. For both messages, the Claude Code error reference points to the same remedy, which is to use pre-configured OAuth credentials. These are sign-in credentials arranged in advance. He follows the topic titled "Use pre-configured OAuth credentials" in the Claude Code documentation to set that up.